Offering zero data retention (ZDR) to end customers starts with a question to your account team if you use Claude through a cloud platform: can you offer it? End customers are the customers who use Claude through your product or platform. Ask before doing the ZDR work that belongs to user profile setup, in which you accept terms covering end customer traffic, check eligibility and split traffic into workspaces.